**A vanished data directory comes first**

Losing the entire `data/` directory changes the order of repairs on a Claude Enterprise MCP tunnel run with Docker Compose. Even if the server certificate has expired or missed its renewal, recreate the data directory before touching the certificate. Docker may tip you off to the loss by reporting `bind source path does not exist`.